**Confirming that a grant assignment worked**

After adding an Anthropic-issued grant to a custom role in Claude Enterprise, you can check the result in two places. One look covers what the grant requires, which varies by grant and might be a member cap or data retention; that list appears in the grant's section at Organization settings > Grants. The second look is at the role itself: under Organization settings > Roles, it displays the label "Grant role."